**Will Claude shrink a 1400×1050 product photo?**

Counting 28-pixel patches answers it. The width gives `⌈1400 / 28⌉ = 50`, the height gives `⌈1050 / 28⌉ = 38`, and their product is 1,900. A standard-tier Claude model accepts at most 1,568, so it scales the photo down. A high-resolution-tier model accepts up to 4,784 and keeps it at full size. The threshold being tested is the visual token limit, which settles the final dimensions of almost every ordinary photo or screenshot; the edge limit takes over only for elongated images.